**Where does the session ID go when listing resources?**

*Query string or JSON body? I tried thinking it through as `?session_id=...` but I'm not sure.*

Neither one. For List Session Resources, the beta Claude API endpoint for Managed Agents sessions, the ID is part of the URL path. The route is `GET /v1/sessions/{session_id}/resources`, and `session_id` is its single path parameter. It is a string, and it tells the API which session's resources to return.

With the ID stored in a shell variable, the URL looks like this:

```
https://api.anthropic.com/v1/sessions/$SESSION_ID/resources
```

The query string is where the two optional parameters go, `limit` and `page`, which control pagination.